A request from a meeting-notes app keeps failing, and its developer wants to see exactly what goes over the wire so she can paste it into a bug ticket. The Anthropic CLI, `ant`, offers `--debug`, which prints HTTP requests and responses to stderr:

```sh
ant messages create --model claude-opus-5-6 --max-tokens 1024 \
  --message '{role: user, content: "Hello"}' --debug
```

She should read the output before sharing it, because redaction is narrow. `ant` hides only a fixed list of request headers: `Authorization`, `X-Api-Key`, `Cookie` and a few others. The rest prints in full. That covers request and response bodies, including prompts, uploaded files and vault secrets. It also covers response headers and other request headers, such as a token supplied in `ANTHROPIC_CUSTOM_HEADERS`. Anything sensitive in those places has to be removed by hand before the text goes into the ticket.